**The pending request in background compaction**

A pending request, in background compaction on the Claude Messages API (beta on select models, header `compact-2026-09-04`), is a summary request that has been neither swapped in nor found to have failed. No second compaction request should start while one is pending. Once it completes without a compaction block, the pending state ends and a new compaction request may begin. In this Python fragment, `pending` is a `Future`, and `swap_in` edits `history` only when a block came back.

```python
if pending is not None and pending.done():
    swap_in(history, pending.result(), sent)
    pending = None
```